**To let a Managed Agents environment reach my tunneled MCP server, I just tick "Allow MCP servers", right?**

The recommended setup leaves that checkbox unchecked and allows the specific host instead. If the Claude Console's Create session dialog box warns below the **Environment** field that the environment blocks MCP servers, click **Edit environment**, which opens in a new browser tab.

Under **Networking**, add the host from the MCP server card's **Resolves to** line to **Allowed hosts**, for example `wiki.abcd1234.tunnel.anthropic.com`. Click **Save** and go back to the tab with the dialog box. When no warning appears for the selected environment, continue without editing it. MCP tunnels on Claude Platform are in research preview.